# Three kinds of measurement and where a hill-climb keeps them

One rule governs every number in an eval hill-climb of a Claude-powered app (`/claude-api hillclimb`): the user must be able to check the recommendation from the flow directory alone, meaning `report.html`, `narrative.md` and the per-round `vN/` files. Chat history does not count. Any metric that informs the choice of variant has to be on the record before the recommendation is made.

| Kind | Example | Where it is recorded |
|---|---|---|
| Per-row metric | A grade computed for each case | Result rows, status table, report |
| Aggregate metric | Inter-rep consistency | Per-variant comparison table in `metrics.md` |
| Leading indicator | How often the agent called the tool | Its own column, separate from the score |

**Per-row metrics** sometimes begin life in a scratch script mid-loop. Once such a number changes which variant would be picked, iteration stops and four steps run in order: the runner's grader gains the metric so every row carries it, `_state.json` declares it under `metrics`, the existing variants are re-graded in place, and the report and status table are rebuilt. The recommendation follows those steps.

**Aggregate metrics** are computed across cases, so no single row can hold them. The table in `metrics.md`, which the full report viewer renders, puts the comparison itself on record, where a prose summary would only describe it.

**Leading indicators** answer a different question from the score. The rate at which the agent wrote to memory, called the tool or produced the artifact shows whether the mechanism engaged. The score shows whether it helped.